**Q: We already run other scanners and have a big backlog of alerts. I believe Claude's triage can take their output too, correct?**

Correct. Anthropic says Claude can be handed raw findings from any scanner. In the triage workflow, available in Claude Security and as the open-source Triage skill, Claude does three things with them. It reads the surrounding code to confirm exploitability. It deduplicates by root cause, so reports that stem from the same underlying flaw are grouped. Finally, it ranks findings by precondition and impact. Anthropic's stated purpose is to let engineers focus and work on real issues first.